To look up which endpoints the Zoom Virtual Agent API offers, the partner-built Zoom plugin for Claude carries an inventory whose methods and paths come from the `paths` object of the official Zoom API Hub OpenAPI document. Because it is generated that way, the list mirrors Zoom's own specification. It sits in the plugin's rest-api skill, in the anthropics/knowledge-work-plugins repository on GitHub, at this path within the plugin:

```
skills/rest-api/references/virtual-agent.md
```